**`"additionalProperties": false` in raw schemas for Claude**

The setting `"additionalProperties": false` belongs on each object of a raw JSON schema (one sent as plain JSON) for Claude's structured outputs, so a nested object needs it just as the outer one does. The same preparation step includes taking out JSON Schema features that structured outputs don't support, since those return a 400 error.

```json
{
  "type": "object",
  "properties": {
    "shipping": {
      "type": "object",
      "properties": {"carrier": {"type": "string"}},
      "required": ["carrier"],
      "additionalProperties": false
    }
  },
  "required": ["shipping"],
  "additionalProperties": false
}
```